Marcus is writing an internal lookup tool for a retail chain. His handover notes list the name `github-actions` and a long string starting with `fdis_`, and he isn't sure which value belongs in the request URL.

The `fdis_` string is the one. In the Claude API, a federation issuer is a registered external OIDC identity provider, and its ID has the form `fdis_...`, for example `fdis_01SDCCSbTxrXDpWc1phhtcfK`. The Get Federation Issuer endpoint takes that ID as `federation_issuer_id`, a string path parameter, so it sits in the URL path itself:

```
GET /v1/organizations/federation_issuers/fdis_01SDCCSbTxrXDpWc1phhtcfK
```

The readable name comes back in the response as `name`. Marcus's tool must authenticate with an OAuth access token that has the `org:admin` scope; Admin API keys are not accepted.